**Can an API key in a header reach Anthropic?**

An API key that a Claude Code session sends in any header other than `Authorization` reaches Anthropic by default when the session runs behind a self-hosted Agent Proxy, unless the proxy removes that header. Cookies and query string values go along by default too, next to the method, host, and path. The `Authorization` value is left out, and today so are request and response bodies. The message carrying these details is the proxy's check, sent before the request is forwarded.